Before contractors start using a home-automation firm's scripting agent, the lead wants it to know one house rule about indentation from its very first session.

A Claude Managed Agents memory store (beta) can be seeded through the API before any session runs. A memory is a piece of content saved at a path in the store. In Python, pass the store's ID, a `path` and the `content`, where `store` is the memory store:

```python
mem = client.beta.memory_stores.memories.create(
    store.id,
    path="/preferences/formatting.md",
    content="Always use tabs, not spaces.",
)
```

The returned `mem` carries the `id` needed for later calls. Create does not overwrite. If the rule changes, running the same create with new text isn't the way to apply it. Call `client.beta.memory_stores.memories.update()` with the memory's ID, which modifies the existing memory.